**A mail host name that the certificate doesn't list**

Imagine a mail certificate issued for `smtp.example.com` while a self-hosted Claude Managed Agents server is configured to reach the mail server as `mail.example.com`. The configured name isn't on the certificate, and the server logs `the certificate is not valid for the configured host`. Entering `smtp.example.com`, the name that the certificate carries, and restarting the server resolves it. The setting to edit is `mail.host`.